To get a demo running quickly, a developer on a trail-conditions app let the agent's weather-service key be used with any host. The agent only ever calls one known address with it, so a teammate suggests tightening this before launch.

The setting is `networking` on an `environment_variable` credential in Claude Managed Agents vaults (beta, header `managed-agents-2026-04-01`). That credential swaps a placeholder for the real secret in outbound requests. `"type": "limited"` with an `allowed_hosts` list is strongly recommended, because the key is then never shared with unauthorized hosts. A Notion key would use:

```python
"networking": {
    "type": "limited",
    "allowed_hosts": ["api.notion.com"],
},
```

Keep `"type": "unrestricted"` for callers that reach domains you can't enumerate in advance.

This list controls which requests use the secret, not which requests are allowed. The domain must also be permitted at the environment level, through `unrestricted` networking or an `allowed_hosts` entry. A secret-substituted request succeeds only when both levels include the domain.